**The `cost` object in the Claude for Government Analytics API**

A row from the `/cost` path of the Analytics API (beta) has a `cost` object where a `/usage` row has `usage`. It contains `currency`, `amount`, `list_amount`, and `requests`:

```json
"cost": {
  "currency": "USD",
  "amount": "288.678000",
  "list_amount": "288.678000",
  "requests": 73
}
```

`amount` is a string in US cents, so the value above is about $2.89. It is an estimate, not the invoice, and usage on Anthropic-managed tiers, which the seat price covers, adds `0` to it.